**Finding saved environments when the prompt box is centered**

If Claude Desktop's Code tab shows the prompt box in the middle of the window, look to the controls beneath it to create or use a saved environment (a stored place for Claude Code to run). Open the first control, the folder menu. For a new local or SSH environment, an **Open a folder** item means you should pick your project folder and then reopen the menu. **New environment** and your saved entries are under **Environments**. With no session started yet, begin one in any folder to make that submenu appear.